**Encryption keys on the Claude Console's Data retention page**

**Encryption keys** is the part of the Data retention page in the Claude Console where a Claude Platform organization adds an Azure Key Vault customer-managed encryption key (CMEK). If it isn't displayed, pick **Organization** from the dropdown menu at the top. After being added there, the key is attached to a workspace. Teams that prefer automation can script the adding and attaching with the Admin API instead.